The AWS IAM User Guide is the reference to consult for policy syntax and evaluation logic when writing access rules for Claude Platform on AWS, which uses AWS IAM for access control through actions in the `aws-external-anthropic` namespace. A second AWS manual handles a different topic. The AWS CloudTrail User Guide explains how audit logging is configured.